**Q: I copied "Stop Task" straight out of my Claude Code transcript into a deny rule, and it does nothing. What did I miss?**

`Stop Task` is only a display label. The text shown for a tool in the transcript and the permission dialog can differ from the tool's canonical name, and Claude Code permission rules don't match the label. Hook matchers don't match it either. The canonical name of this tool is `TaskStop`, so write the rule like this:

```json
{
  "permissions": {
    "deny": ["TaskStop"]
  }
}
```

For deny and ask rules, Claude Code shows a startup warning about a rule like `Stop Task` that doesn't match, so check the messages when a session begins. The Claude Code tools reference lists the canonical names to use.